**Whose job is it to attach the context?**

Two engineers building a note-taking app disagree. Their app connects to a server that offers meeting notes as background data. Dana assumes the model fetches the notes when it likes, while Ravi thinks their own app has to handle them.

Under the Model Context Protocol (MCP), Ravi is right if the notes are offered as Resources. The MCP specification version 2026-07-28 describes Resources as the application-controlled server primitive: contextual data attached and managed by the client. A primitive is one of the building blocks that a server provides.

Dana's picture matches a different primitive. Tools are model-controlled functions exposed to the LLM, and they can retrieve information. Prompts, the third primitive, are user-controlled. Because the team wants its app in charge of which notes accompany a conversation, it keeps them as Resources and builds the attaching and managing into the client.